**Pointing an AI agent at a hosted test-data server**

To let an AI agent reach TestDino test data, the user registers a remote server in the agent's MCP config, under `mcpServers`, with the key `testdino` and the URL `https://mcp.testdino.com`:

```json
{"mcpServers": {"testdino": {"url": "https://mcp.testdino.com"}}}
```

Once the entry is saved, the client needs to be reloaded and a new chat opened. These steps make up the Quick Start in the TestDino Plugins README, and the server they register is TestDino's hosted remote MCP server.